**Choosing the model for the Auto mode safety check**

Claude Code runs a built-in safety check in **Auto mode**, and administrators of Claude Desktop on 3P (third-party) can pick the model that performs it in Code sessions. The choice holds until that check ends, and it is made with the configuration key `autoModeClassifierModel`. An organization that also deploys Claude Code managed settings should look for `CLAUDE_CODE_AUTO_MODE_MODEL` there, since a value set that way can win over the Desktop key.